A very long journaling conversation fails in Aiko's visionOS app, and later a request drops on a flaky train connection. Neither failure matches the Claude-specific branch she wrote, and she wonders where these errors are supposed to land.

Her `LanguageModelSession` is driven by `ClaudeLanguageModel`, the entry point of Claude for Foundation Models, a beta Swift package for Apple's Foundation Models framework on the OS 27 betas. `ClaudeError` covers only provider errors that have no equivalent in Apple's `LanguageModelError`. The general `catch` placed after the `ClaudeError` cases handles the rest: Foundation Models errors (guardrails, context length, decoding) and transport errors.

```swift
do {
  let response = try await session.respond(to: prompt)
  print(response.content)
} catch ClaudeError.missingCredential {
  // Prompt for an API key.
} catch {
  // Foundation Models errors (guardrails, context length, decoding) and transport errors.
}
```

A context-length error and a network failure both reach that final clause.